Writing code is optional when the goal is simply to look at how a Claude Enterprise organization engages with and adopts Claude. Programmatic retrieval goes through the Claude Enterprise Analytics API, but someone who would rather view engagement and adoption data in the product can open https://claude.ai/analytics/activity. That page in claude.ai is the Analytics dashboard.